Ultracode is a Claude Code setting. While it is active, Claude plans a dynamic workflow for each substantive task in the session. You switch it on with this command:

```
/effort ultracode
```

The setting has a cost to keep in mind: requests use more tokens for as long as ultracode is on.